If a row shows `starting_at` of `2026-09-03T00:00:00Z` and `ending_at` of `2026-09-04T00:00:00Z` although the query spanned a week, the beta Usage and Cost Analytics API on Claude Platform has divided the range into UTC days. The cause is `time_bucket_width=1d`. Hourly slices come from `1h` and per-minute slices from `1m`. The split applies to each grouped combination separately, and the parameter can be left out when no split by time is wanted.